**Why a conversion can fail until the MCP client resolves a link**

Order matters when an application runs its own Model Context Protocol (MCP) client alongside an Anthropic SDK. Resolution through the MCP client comes first, and conversion to Claude API format comes second. If an unresolved resource link reaches one of the SDK's client-side conversion helpers, the helper can reject it as a value the Claude API doesn't support. Go code then receives `UnsupportedValueError` as a returned error, Java and C# code sees `AnthropicInvalidDataException`, and the general name for the failure is `UnsupportedMCPValueError`.